**`content_too_large` for the `web_fetch` tool in the Anthropic Java SDK**

`content_too_large` is an error code of the `web_fetch` tool. The Anthropic Java SDK added it in version 2.62.0 (2026-09-10). That release also contained two performance improvements for streaming: tool input JSON was appended in place, and text deltas, the incremental pieces of streamed text, were buffered so that blocks were no longer rebuilt on each delta.